`tls.crt` and `tls.key` arrive from the infrastructure team at a moving company, and the engineer connecting claude.ai to the crew-scheduling server is tempted to run the install immediately.

A gate comes first. With "Your own server certificate" for a Claude Enterprise MCP tunnel, you create and check the certificates before deploying. Once the certificate authority has been added to the tunnel with an Owner, check the server certificate, and go on only if it passes.

After a pass, point the stack's proxy at the certificate. Replace the `certificates` block in the Helm `values.yaml` with:

```yaml
certificates:
  serverCertSecret: tunnel-tls
```

Create the matching Secret from the directory that contains the certificate and its key:

```bash
kubectl -n mcp-tunnel create secret generic tunnel-tls \
  --from-file=tls.crt --from-file=tls.key
```

This option runs no renewal job, so the engineer must also renew the certificate before it expires.